# Alert Rules for a Claude Platform Integration

Each rule below names a signal, the platform change that made it worth watching, and the response.

**Rule 1: Requested speed differs from delivered speed.**
*Signal:* a request sent `speed: "fast"`, but `usage.speed` in the response reports otherwise.
*Background:* fast mode, the premium-priced speed option, was removed for Claude Opus 4.6 on June 29, 2026. Such requests to `claude-opus-4-6` returned no error; they ran at standard speed and were billed at standard rates. An error-rate monitor therefore could not detect the change.
*Response:* migrate to Claude Opus 4.8 to keep fast mode.

**Rule 2: Fast requests still name Claude Opus 4.7.**
*Signal:* any outgoing request that pairs `claude-opus-4-7` with `speed: "fast"`.
*Background:* this combination was deprecated on June 25, 2026, with removal set for July 24, 2026. Unlike the Claude Opus 4.6 case, it was to return an error after removal.
*Response:* switch to fast mode for Claude Opus 4.8.

**Rule 3: 400 errors on `claude-sonnet-5`.**
*Signal:* a rise in 400 responses after a migration.
*Background:* Claude Sonnet 5, launched June 30, 2026, rejected manual extended thinking (`thinking: {type: "enabled", budget_tokens: N}`) and non-default values of the sampling parameters `temperature`, `top_p` and `top_k`.
*Response:* inspect the failing request for either cause and remove it.

**Rule 4: A scheduled agent run fails or a deployment pauses.**
*Signal:* a Claude Managed Agents webhook event.
*Background:* from June 30, 2026, webhooks covered agent, deployment and deployment run events, including a newly published agent version.
*Response:* trigger the alert from the webhook; no polling job is needed.